The single-agent-loop skill lives in `skill/SKILL.md` of Anthropic's GitHub repository anthropics/single-agent-loop-kit. It works on a codebase in which a router or orchestrator delegates to specialist subagents, and moves that codebase in stages toward one agent loop that loads skills and tools on demand. Its description lists the requests it is meant for: auditing subagents, deciding which ones to fold, merge, keep or call as tools, folding a subagent into a skill, and checking whether a fold held up. Folding means turning a subagent into a skill and tools inside the main agent.